**A row's `ending_at`**

`ending_at` on a row of `GET /v1/organizations/analytics/user_cost_report` (legacy, Claude Enterprise) marks the exclusive end of that row's UTC time bucket, as an RFC 3339 timestamp. It equals the row's `starting_at` plus one `bucket_width`. The field is null unless `bucket_width` is set, and setting `bucket_width` also requires the `ending_at` query parameter.

```bash
curl -G https://api.anthropic.com/v1/organizations/analytics/user_cost_report \
    -H 'anthropic-version: 2026-10-21' \
    -H "Authorization: Bearer $ANTHROPIC_API_KEY" \
    -d 'starting_at=2026-09-01T00:00:00Z' \
    -d 'ending_at=2026-09-08T00:00:00Z' \
    -d 'bucket_width=1d'
```